An explicit yes from the business owner must come before anything is sent, posted, paid or written to their systems. Approving how bills are coded does not approve paying them, since those are two distinct approvals, and payroll is only staged until the owner presses the button. Anthropic's README calls these pauses approval gates and says every skill in the Small Business plugin for Claude stops before acting.